**Q: Dumped `session_state.messages` from the Python bot in Anthropic's customer support agent guide. Some assistant entries have a list as `content` and others have a plain string. Bug?**

That mix is intended. The chatbot saves Claude's turns in two forms. A turn that requests a tool is stored as the whole list of content blocks, including the `tool_use` block:

```python
{"role": "assistant", "content": response_message.content}
```

A reply meant for the customer is stored as a string, taken from the first text block of the response:

```python
{"role": "assistant", "content": response_text}
```

The guide's Streamlit interface relies on the difference. While redrawing the conversation, it displays a message only when `isinstance(message["content"], str)` is true, so tool use blocks are skipped.